**We allowlisted claude.ai, so why won't artifacts load?**

*Our network restricts outbound traffic. I added `claude.ai` and thought that was all Claude Code artifacts needed, since the links point there.*

Allowing `claude.ai` alone isn't enough. An artifact is a web page that Claude Code publishes to a claude.ai URL, but the viewer on claude.ai loads each artifact from a sandboxed `*.claudeusercontent.com` origin. An organization that restricts outbound network access should have both entries in its allowlist:

```text
claude.ai
*.claudeusercontent.com
```

Artifacts can also load fonts and JavaScript libraries from third-party hosts. Typefaces come from Google Fonts, and scripts can come from cdnjs, Tailwind, jQuery, unpkg, Plotly, and selected paths on jsDelivr such as `/npm/`.